The tool-usage chart for a music-catalog cleanup service looks far too quiet. Four helper agents are fixing track metadata, yet the chart, which is fed by the session's one event stream, records little beyond the lead agent's own calls.

In a Claude Managed Agents (beta) multiagent session, the session-level stream is the primary thread. It carries the coordinator's trace plus a condensed view of the subagents: thread status transitions and cross-thread messages. It does not carry every tool call a subagent makes, so the chart is undercounting.

Each subagent works in its own thread, and that thread's events are listed with `GET /v1/sessions/{sid}/threads/{tid}/events`. With the Python SDK:

```python
events = client.beta.sessions.threads.events.list(thread_id, session_id=session_id)
```

Thread IDs come from the `session_thread_id` on `session.thread_created` events or from `client.beta.sessions.threads.list(session_id)`.